**Keeping the MCP webhook handshake from leaking or flooding**

A client whose callback endpoint fails the challenge handshake never sees the endpoint's raw response. Under SEP-3415 (the MCP Events extension, created 2026-10-05) it sees only the category `challenge_failed`, the value used in the `lastError` field of delivery status. The handshake request gets no lighter treatment than an event delivery: delivery-time IP validation and the ban on following redirects are both MUST-level SSRF protections for it, and a per-destination-host rate limit is recommended at SHOULD level. These rules govern the request known as the verification POST.